Chloe is approving her tenth shell command in a row during a long dependency upgrade. She would like to say yes to this one and stop being asked so often for the rest of the session.

The Claude Code CLI offers that in the prompt itself. In v2.1.247 or later, in the Manual and `acceptEdits` permission modes, and when auto mode is available, a Bash command's permission prompt includes **Yes, and switch to auto mode**. Selecting it approves the command and moves the session to auto mode, where a classifier model reviews actions in her place.

Some prompts lack the option. PowerShell tool prompts don't offer it. Claude Code also leaves it off prompts forced by one of her `ask` rules or by a hook, because auto mode still shows those prompts, so switching wouldn't remove them.